Databases on AWS, a plugin in the Claude marketplace, lists Aurora Dsql, Awsknowledge and Cloudwatch among its included components, and its listing says where each one operates. Aurora Dsql is labeled "Runs on your computer," and Cloudwatch has the same label. Awsknowledge is described differently: it connects to the host `knowledge-mcp.global.api.aws`. Of these three components, two run on the user's machine and one connects to a named address.